**Bumping the model from Claude Sonnet 5.5 to Claude Sonnet 5.6 should be a one-line change, yes? Our calls send `"between_tools"`.**

Expect more than one line. Claude Sonnet 5.6 always thinks and isn't one of the models that can turn thinking off, and code that turns off thinking fails on a model that always thinks. The `"between_tools"` value of `thinking.type` is the off setting for Claude Sonnet 5.5 (at `high` effort or lower), so take it out of your Messages API requests when you change models. To move a thinking-off workload to Claude Sonnet 5.6, start at `low` effort. Low effort also works on models that do allow thinking off, which makes it the more portable setting.